# Cost and usage analytics in the Anthropic Rust SDK

The Anthropic Rust SDK (anthropic-sdk-rust) places organization analytics in its beta namespace, under `client.beta().organization().analytics()`. Five of the resources there deal with cost and with usage or cost reports. All five expose one method, `list`, which takes its own parameter type, sends a `GET` request and, once awaited, yields a `Page` of one item type.

The plainest of the five is `cost()`. Its `list(CostListParams)` method reads `GET /v1/organizations/analytics/cost`, and the page it produces is `Page<BetaAnalyticsCostItem>`.

The remaining four come in two pairs, one for usage and one for cost. In each pair, one resource returns items whose type name ends in `TimeBucket`, while the resource with the `user_` prefix returns items whose type name ends in `UsersItem`.

| Resource | Parameter type | Endpoint | Awaited result |
| --- | --- | --- | --- |
| `usage_report()` | `UsageReportListParams` | `GET /v1/organizations/analytics/usage_report` | `Page<BetaAnalyticsUsageReportTimeBucket>` |
| `user_usage_report()` | `UserUsageReportListParams` | `GET /v1/organizations/analytics/user_usage_report` | `Page<BetaAnalyticsUsageUsersItem>` |
| `cost_report()` | `CostReportListParams` | `GET /v1/organizations/analytics/cost_report` | `Page<BetaAnalyticsCostReportTimeBucket>` |
| `user_cost_report()` | `UserCostReportListParams` | `GET /v1/organizations/analytics/user_cost_report` | `Page<BetaAnalyticsCostUsersItem>` |

Two naming details are easy to miss. First, `cost()` and `cost_report()` are separate resources with separate endpoints, parameter types and item types. Second, the word "user" leads in the resource and parameter names (`user_cost_report`, `UserCostReportListParams`) but moves later and becomes plural in the item type (`BetaAnalyticsCostUsersItem`). The usage pair follows the same pattern, with `UserUsageReportListParams` going in and `BetaAnalyticsUsageUsersItem` coming out.